**Scenario: picking up an interrupted hill-climbing run**

Suppose round 2 of an eval hill-climbing loop (`/claude-api hillclimb`, which reruns a fixed eval on a Claude-powered app after each change) swapped the app's model, and the runner crashed partway through. A new session opens `.claude/hillclimb/<flow>/` the next morning. What survives, and what should be left alone?

**Where the loop was.** `_state.json` answers this. `current_round` and `reps` give the position, `goal` gives the target (for instance `{"target": "pass", "direction": "higher", "hold": ["cost_usd"]}`), `best` gives the leader so far (such as `{"round": 1, "test_score": 0.70}`), and `train_ids` and `test_ids` preserve the split. `approve_each_round` records whether the user wants to see each diff before it runs.

**Finished cases.** They are still in `v2/results.jsonl`. The file has one line for each case and repetition, and the runner appends a line the moment its case completes.

**Cost after the swap.** Each surviving row recorded `model` from the API response rather than from config. `cost_usd` is derived from that `model` and the row's `usage`, together with `judge_model` and `judge_usage` where present, so the old model's rate cannot attach to the new model's rows. The runner itself never calculated a cost.

**The score table.** Nobody patches `trajectory/scores.tsv`. The report builder, full or lite, derives it from the `results.jsonl` files: cases as rows, rounds as columns, each cell the case's mean on the primary metric.

**The harness hash.** `harness_paths` lists the harness files, for example `["eval/run-eval.mjs", "eval/grade.mjs"]`. `harness_sha` stays untouched, since only the runner writes it, on `--approve-harness`.